**Live YAML output of session events in a shell**

An engineer debugging a Claude Managed Agents run from the command line may need events as they occur, not a single fetched record of the session. Errors, for example, surface as `session.error` events in the stream rather than as a status value. Watching live takes one `ant` CLI command, given the session's ID in `$SID`:

```sh
ant beta:sessions:events stream --session-id "$SID" --format yaml
```

Fetching the session resource by ID is a separate command, `ant beta:sessions retrieve --session-id "$SID"`.